**Q: There seem to be two ways to stream a long Claude reply in TypeScript. How do I pick?**

Decide by what your code wants to end up holding. Both options in the Anthropic TypeScript SDK suit long-running Messages requests, and both avoid the `AnthropicError` thrown for non-streaming requests with `max_tokens` above 21,333.

If the complete message is the goal, use the `client.messages.stream()` helper and then call `finalMessage()`:

```typescript
const stream = client.messages.stream({
  max_tokens: 30000,
  messages: [{ role: "user", content: "Hello, Claude" }],
  model: "claude-opus-5-6"
});
const message = await stream.finalMessage();
```

If your code should read the individual events itself, pass `stream: true` instead:

```typescript
const events = await client.messages.create({
  max_tokens: 30000,
  messages: [{ role: "user", content: "Hello, Claude" }],
  model: "claude-opus-5-6",
  stream: true
});
```